Holding a signed Business Associate Agreement (BAA) with Anthropic does not make every Claude API data handling arrangement suitable for health data. One arrangement sits outside the BAA and lacks HIPAA eligibility, so protected health information (PHI) must never go to a workspace that uses it. That arrangement is Enterprise Frontier Safeguards, abbreviated EFS. Its zero data retention form, EFS ZDR, is in beta.